**When should an agent speak up mid-task?**

Only two events justify a mid-task update in one lean communication style: an important finding or a change of direction. Around that rule sit a one-sentence preview before any tool runs and a final message that states the outcome first, leaving supporting detail below for those who want it. Claude Opus 5, which narrates readily in agentic sessions, can be steered this way with an example prompt that opens:

```text
Before your first tool call, say in one sentence what you're about to do. While working, give a brief update only when you find something important or change direction.
```